The restart prompt in third-party (3P) deployments of Claude Desktop gained a new trigger in v1.46388.1 on 2026-09-04. It began appearing when device-managed configuration changed while the app was running, meaning the managed plist, the Windows policy registry, or the Linux managed-settings file. The prompt escalated to a required restart after the window set by `relaunchEnforcementHours`. Previously, only configuration changes served from a customer bootstrap endpoint prompted a restart.